**What report-builder delivers, and in what order**

The report-builder skill belongs to Anthropic's Small Business plugin, in the GitHub repository anthropics/knowledge-work-plugins. It turns an owner's plain-English description of a recurring report into a repeatable one. At the delivery step, the skill tells Claude to produce two artifacts every time and in a fixed order: a chat summary, then an XLSX workbook.

The summary follows `reference/output_template.md` and opens with what changed and what it means, not with a table. The skill's reasoning is that the owner asked for a report because they want a decision, not a spreadsheet. In its words, "The summary is the product; the workbook is the appendix."

Four writing rules govern the summary, and every reporting skill in the plugin shares them. Numbers lead and words follow. Each number carries its comparison, since a figure with no baseline is a missed insight. The outlier is named outright. The summary holds three findings at most, and the workbook takes everything else.

That workbook starts with a summary tab, gives each metric group its own tab, and ends with a tab of raw pulled data so the owner can check the math. Claude is told to build it with a script rather than by hand.

A report page follows these two artifacts. Its format comes from the `Output preference` stored in the owner's `## Business context` block, under a shared style rule kept in `../../shared/artifact-style.md`. The skill never defaults to a markdown file, and the page is an addition to the summary and workbook, never a replacement for them.